**Leadership keeps opening last week's renewal spreadsheet by mistake. Is there a better way to hand them the audit from Claude Cowork?**

Ask Claude Cowork to publish the renewal-risk table as an artifact. A spreadsheet is only a snapshot, while an artifact gives leadership one link to open, with filters for things like segment, owner, and risk. A prompt such as this does it:

```
Publish that renewal-risk table as an artifact for sales leadership, filterable by segment and owner.
```

Cowork writes the artifact link back to your working folder. Because risk moves week to week, you can also set up a scheduled task with `/schedule` that rescores the book and refreshes the artifact.